`--range 100-199` is the curl option used to test partial downloads for a Claude connector that returns files through the experimental `io.modelcontextprotocol/files` MCP extension. Call the tool with a `tools/call` request for a file of at least 300 bytes that doesn't repeat, then fetch the download target's URL twice:

```bash
curl --include 'URL'
curl --include --range 100-199 'URL'
```

A single-use URL has to be replaced with a new one before the second fetch. Storage that serves parts answers `200`, then `206` with bytes 100 to 199.